The `strict` flag belongs to an individual tool definition in a Claude API request. It turns on strict tool use, which makes Claude's inputs to that tool follow its JSON schema, and it sits at the same level as `name`, `description` and `input_schema`. In a Python tool dictionary, the placement looks like this:

```python
{
    "name": "get_weather",
    "description": "Get the current weather in a given location",
    "strict": True,
    "input_schema": {
        "type": "object",
        "properties": {"location": {"type": "string"}},
        "required": ["location"],
        "additionalProperties": False,
    },
}
```

The flag is a sibling of `input_schema` and stays outside the schema object itself.